**Ultralytics YOLO (Claude marketplace plugin)**

Ultralytics YOLO is a plugin listed in the Claude marketplace at claude.com/marketplace/plugins/ultralytics-yolo. Its listing describes it as a set of agent skills for Ultralytics YOLO and Ultralytics Platform. The skills cover model selection, dataset annotation, training, tuning, inference, export and deployment. That work can go through the Platform web UI, the Python package, and two command-line interfaces (CLIs), `yolo` and `ul`.